**How to run a portfolio sweep with `modernize-assess`**

These steps cover Portfolio mode of `/code-modernization:modernize-assess`, a command in Anthropic's code-modernization plugin for Claude Code that surveys many legacy systems at once.

1. **Put `--portfolio` first.** Portfolio mode runs only when the arguments begin with `--portfolio`, and it uses the directory that follows. Otherwise the first token is treated as a single system's name, so any other flag in first position would be mistaken for that name.

2. **Expect a count before the agents start.** When the Workflow tool is available, Claude lists the subdirectories itself, since the workflow script has no filesystem access:

   ```
   ls -d <parent-dir>/*/ | xargs -n1 basename
   ```

   It then tells you how many there are. One survey agent runs per system, so 30 systems means 30 agents.

3. **Let the workflow run.** The plugin registers it by name:

   ```
   Workflow({
     name: "code-modernization:modernize-portfolio-assess",
     args: { parentDir: "<parent-dir>", systems: ["<sub1>", "<sub2>", ...] }
   })
   ```

   If the tool does not know that name, Claude passes `scriptPath: "${CLAUDE_PLUGIN_ROOT}/workflows/portfolio-assess.js"` instead. Without the Workflow tool, Claude collects the same row for each system itself.

4. **Resume after an interruption.** Each agent returns a metrics row, and the workflow calculates the COCOMO index, a relative size measure, in code so that all rows share one formula. If the session dies mid-sweep, relaunch with `resumeFromRunId`; systems that had finished return from cache.

5. **Open `analysis/portfolio.html`.** It has one row per system and these columns: System, Lang, KSLOC, Files, Complexity per KSLOC, Most complex file, Dep Freshness, Doc Coverage %, Complexity index and Risk. The index and Risk cells are graded green to red, and a 2–3 sentence recommendation names which system goes first and why.